**Where's the per-app roster of everyone who has connected through Linked billing?**

Open your app in the Claude Console and go to its **Overview** tab. The **Linked customers** list there has each customer that linked the app, shown with the connection ID. A connection is the tie between a customer's Claude organization and one of your user profiles, and its ID comes back as `connection_id` in the code exchange response, which your back end stores with the customer's record. The ID in the list should match the one you stored, so comparing the two is a direct way to confirm a test link before you check the bill. Linked billing is part of Claude Platform OAuth and is in beta.